**Q: A teammate claims that we have to rewrite our caching code to benefit from Claude Fable 5.2's lower threshold. We're coming from Claude Opus 4.8. True?**

No code changes are required. Prompt caching has a minimum cacheable prompt length, and that minimum depends on the model:

- **Claude Opus 4.8:** 1,024 tokens
- **Claude Fable 5.2:** 512 tokens

A 600-token prompt was too short to cache on Claude Opus 4.8, but the same length can create a cache entry on Claude Fable 5.2. A 400-token prompt falls below both minimums.

The migration task is a review. Look for prompts near the minimum, since any prompt of 512 tokens or more can create cache entries after the move.